**How do I archive one thread inside a Managed Agents session over HTTP? What goes in the body?**

The example requests put nothing in the body. The Claude API's Archive Session Thread endpoint, part of the Managed Agents beta, is a `POST` to this path:

```
POST /v1/sessions/{session_id}/threads/{thread_id}/archive
```

A thread is an execution thread within a session, and each session has one primary thread plus zero or more child threads. You identify the one to archive through two path parameters, `session_id` and `thread_id`, both strings. The examples send no JSON payload, only the URL and headers, including `anthropic-beta: managed-agents-2026-04-01`.